Claude Code is an agentic assistant from Anthropic that runs in the terminal, where "agentic" means that it takes actions through tools instead of only answering in text. Coding is what it excels at, but its scope is wider than programming. Anything that a person can do from the command line is within reach, including writing docs, running builds, searching files and researching topics.